**Q: I want to read the code of Anthropic's own plugins for Claude Code. They're developed in the main claude-code repo, correct?**

They are developed in a different repository. According to the README of anthropics/claude-code, Anthropic's Claude Code plugins are developed in claude-plugins-official, that is, the GitHub repository anthropics/claude-plugins-official, found at https://github.com/anthropics/claude-plugins-official. That is the place to look for the development of Anthropic's plugins for Claude Code, the agentic coding tool that runs in the terminal. The same README also refers readers to a plugins directory for more about plugins.